A team automates data entry into an old desktop accounting program by letting Claude see and operate the screen. Their code still sends a beta header from an earlier prototype, and the lead wants to move to something stable.

On the Claude API, the stable choice is `computer_toolset_20260801`, which needs no beta header. It succeeds two beta versions of the computer use tool:

- `computer_20251124`, with header `computer-use-2025-11-24`
- `computer_20250124`, with header `computer-use-2025-01-24`

Each beta version is available on the models listed for it. To move, the team declares the new type in `tools` and drops the computer use header, after checking model support.

```json
{ "type": "computer_toolset_20260801" }
```

If they later automate the vendor's web portal, the browser use tool fits. Its first version is `browser_toolset_20260801`. Both are client toolsets, whose calls the application runs.